**How a webhook receiver learns a new MCP subscription `id`**

A webhook receiver normally finds the signing secret by subscription `id`, but on a first subscribe the `id` is unknown to it. It resolves this by testing the registered secrets that are still unbound. When one verifies, it echoes the challenge back and associates the new `id` with that secret. The message handled this way is the `verification` envelope, which stops at the receiver and is never forwarded to the SDK. The procedure appears in the non-normative SDK guidance of MCP SEP-3415 (Events extension, created 2026-10-05).